**Telling whether an MCP task is still running or was stopped**

A client that receives a task handle in place of a `tools/call` result needs to know what has happened to the request. If processing is still under way, the task reports `working`. If the request was cancelled before it could finish, the task reports `cancelled`. Three more states complete the set of five: `input_required`, `completed` and `failed`. All of these are values of the task's `status` field, defined in the Model Context Protocol (MCP) Tasks Extension proposal SEP-2663 (Final, created 2026-04-27). Protocol changes made after finalization appear in the current specification and not in the SEP.